Whether an admin filled in the issuer identifier when connecting an authorization server to Claude Tag decides which audience that server should expect. If the field was left blank, Claude's identity tokens are addressed to the token endpoint URL just as it was registered, such as `https://auth.example.com/oauth2/token`. If it was filled in, they are addressed to that identifier as typed, an HTTPS URL on the token endpoint's host such as `https://auth.example.com`. Either way, the value arrives in the one-element `aud` array.